**Building picture cards and scrolling panes in a Claude Code mod**

A mod author who wants an image and its surrounding layout to act as a single control in the terminal can place `Box` and `Image` elements inside a `Button`, an arrangement called a picture card. For a pane that should scroll, the attribute is `overflowY="scroll"`. Both arrived on December 4, 2026 in Claude Code 2.1.337, together with clickable file paths in mod Markdown, a spinner on a `Progress` that is running, and support for unbound chords in `ui.key`.